**Q: What can I actually ask Claude once the Digits plugin is added?**

According to the Digits listing in the Claude plugin marketplace, you can get instant answers about three kinds of financial information: transactions, balances and financial statements. The plugin does this by turning your Digits financials into a live data feed for Claude, so the questions are answered against your Digits data. A question about a particular transaction, about a current balance, or about something in a financial statement falls within what the listing describes. "Instant answers" is the listing's own wording for this capability.